**Validating a gateway config before launch**

An administrator who has edited a Claude apps gateway config can have the file checked while leaving the gateway unstarted. When the gateway does start, a bad managed policy is reported ahead of the Postgres connection. Both behaviors came with Claude Code 2.1.334 (December 1, 2026). The check-only run is requested by adding `--check config` next to `--config`:

```
claude gateway --config <file> --check config
```